# Onboarding letter: the progress line in our planning assistant

Welcome to the team. You will soon meet the code that prints a progress line while Claude reasons about a plan. Those lines are thinking titles, and this Python SDK call to the Claude API with Claude Opus 5.6 produces them:

```python
client = anthropic.Anthropic()

with client.beta.messages.stream(
    model="claude-opus-5-6",
    max_tokens=16000,
    betas=["thinking-display-titles-2026-12-01"],
    thinking={"type": "adaptive", "display": "titles"},
    messages=[{"role": "user", "content": "Plan a warehouse inventory audit."}],
) as stream:
    for event in stream:
        match event.type:
            case "thinking":
                print(event.thinking, end="", flush=True)
            case "text":
                print(event.text, end="", flush=True)
```

The `betas` argument sends a beta header. Claude Platform uses these headers to open up experimental features and new model capabilities that have not yet entered the standard API, and titles are still in that stage. Remove the line and `"titles"` returns a 400 error.

Notice that the call streams. Titles need a streaming Messages API request, and a non-streaming one treats `"titles"` as `"omitted"`.

People often ask whether our Managed Agents project can show the same line. It cannot. Only the Messages API offers titles, because an agent has no `thinking` field and therefore nothing to set `display` on. That project tracks progress through session events.

If we ever change clouds, the availability picture is simple for six platforms. The Claude API, Claude Platform on AWS, Amazon Bedrock, Microsoft Foundry, and both the Anthropic managed and Google managed versions of Claude Models on Google Cloud list titles as beta on the Messages API for "All models." Bedrock's `bedrock-runtime` endpoint is listed separately with named models, and there Claude 4.6 and earlier models might reject the header with a 400 error.